The `env` field of each server in the `.mcp.json` of enterprise-devops, the sample Claude Code plugin in the plugin-structure skill's advanced example (plugin-dev plugin, anthropics/claude-plugins-official), passes settings and credentials as references to environment variables, such as `"GITHUB_TOKEN": "${GITHUB_TOKEN}"`. The `${VAR:-default}` form adds a fallback value, as the kubernetes server's namespace setting shows:

```json
"env": {
  "KUBECONFIG": "${KUBECONFIG}",
  "K8S_NAMESPACE": "${K8S_NAMESPACE:-default}"
}
```